**Briefing: what the Zoom classic scope `webinar:master` covers**

`webinar:master` is one of Zoom's classic OAuth scopes, the named permissions that an app requests to call Zoom APIs. The Zoom plugin in anthropics/knowledge-work-plugins lists it in its classic scopes reference with the description "View and manage sub account's user webinars". Its associated APIs fall into five groups.

**The webinar itself.** The scope covers Create a webinar, Get a webinar, List webinars, Update a webinar, Delete a webinar and Update webinar status. It also includes Get webinar's token, Create a webinar template, List webinar templates, Create webinar's invite links, Get webinar tracking sources and List past webinar instances.

**Registrants and panelists.** An app can add, get, list and delete registrants, update a registrant's status and perform batch registration. Registration questions can be listed and updated, and Get webinar absentees is included. Panelists can be added, listed, removed one at a time or removed all at once.

**Polls and surveys.** Polls have five operations: create, get, list, update and delete. Surveys have three: get, update and delete.

**Live streaming.** Three calls apply here, which are Get live stream details, Update a live stream and Update live stream status.

**Branding.** Get webinar's session branding reads the session's branding. Name tags can be created, updated and deleted, while wallpaper and virtual backgrounds can be uploaded and deleted. One further call, Set webinar's default branding virtual background, picks the default background.